**`read_only_repo_ids_removed`**

`read_only_repo_ids_removed` belongs to the `github_access_changes` entries of the `ccr_agent_proxy_profile_updated` activity in the Claude Compliance API (`GET /v1/compliance/activities`). It contains up to 100 numeric GitHub repository IDs that are no longer read-only for a Claude Code agent proxy profile, which is a named bundle of access policy. An ID lands there in either of two cases: the profile can now write to the repository, or it can no longer read it. The array is empty when `read_only_repo_count`, the post-change total of read-only repositories, is not included.